Customers of an online bike shop chat with a sizing advisor, while a background job tags old product photos' captions using the same model. To protect the reserved capacity for shoppers, the developer has been pausing the tagging job by hand during business hours. The Claude API offers a per-request control instead. Because the shop's organization holds a Priority Tier commitment (prioritized tokens per minute for one model version), its Messages API calls use Priority Tier by default. Setting `service_tier` to `"standard_only"` serves a call from standard capacity alone. In the Python SDK:

```python
client = anthropic.Anthropic()

message = client.messages.create(
    model="claude-haiku-4-5-20251001",
    max_tokens=1024,
    messages=[{"role": "user", "content": "Tag this caption: red gravel bike on a trail."}],
    service_tier="standard_only",
)
```

The advisor keeps the default, `"auto"`. Standard tier has best-effort availability. Service tiers are legacy, and new commitments are no longer for sale.